**Q: My identity provider accepted my login, but Claude Code then said `Google Cloud refused this sign-in. Ask your admin to check the Workforce Identity settings.` Did I use the wrong password?**

No, the sign-in at your identity provider went through. The next step failed: Google Cloud refused to exchange the identity provider's ID token for a Google Cloud token. Pass these checks to your admin, who manages in-app Workforce Identity sign-in in the Enterprise Admin Console:

- On the **Connection** page, compare **Workforce Identity audience** and **Workforce Identity billing project** with the workforce pool and its provider in Google Cloud.
- Confirm that the provider in Google Cloud has the same client ID as **Client ID** in **Workforce Identity IdP (OIDC)**.